**Q: We're on GitLab. I assumed Claude Code's `--from-pr` flag only understands github.com links. Right?**

Not since Claude Code 2.1.119. That version, released April 23, 2026, extended `--from-pr` to accept GitLab merge-request URLs, Bitbucket pull-request URLs, and GitHub Enterprise PR URLs.

The same release fixed a related assumption in Claude Code's output. Shorthand references of the form `owner/repo#N` had always linked to github.com. Version 2.1.119 made those links use the host of your git remote, so in a repository whose remote is on your GitLab server, the link points to that host. Use `claude --version` to verify that you have 2.1.119 or newer.